**Do load-test placeholders always come through as strings?**

*My `lookup` tool wants an integer `page`. Since `{{rand:1-50}}` is text substitution, I'm guessing the MCP Inspector sends "17" and my schema rejects it.*

That guess is off. In an MCP Inspector load test, a value made up of exactly one numeric placeholder is sent as a number, so an integer-typed argument receives an integer. A placeholder surrounded by other text yields a string. This command uses both forms:

```bash
mcp-inspector --cli <server> --method tools/call --tool-name lookup \
  --tool-arg id=user-{{seq}} --tool-arg page={{rand:1-50}} --load --load-requests 1000
```

Each of the 1,000 calls gets a distinct string `id` (`user-1`, `user-2` and so on) and a random numeric `page` from 1 to 50.